"What can I actually lock down for the workspaces my teams haven't created yet?" asks the head of engineering at a company that builds inventory forecasting for grocery chains on the Claude API.

On Claude Platform, the answer is the **Policy for new workspaces** in Enterprise Frontier Safeguards (EFS, in beta). It offers these controls:

- Require that Anthropic Human Review is on, or that it is off. This choice sits under **Who reviews flagged cases?**
- Require customer-owned storage, meaning the company's own bucket.
- Require a customer-managed key, meaning an encryption key created in the company's own key management service.
- Name a specific bucket or key.

She finds the policy by selecting **Organization** on the Claude Console's Data retention page. Any bucket or key must be added or registered before the policy requires it, and existing workspaces aren't changed.